**I wrote my own `permissions.allow` list for Claude Code and assumed it would replace the company's. Their allow rules are still active. Why?**

Claude Code is working as designed. `permissions.allow` is a list key, and Claude Code merges it across scopes rather than choosing one file's version. The allow rules in your organization's managed settings and the ones in your own files are combined, so both sets apply together, and adding entries in your file removes nothing from theirs.

One setting changes the picture in the other direction. If your organization sets `allowManagedPermissionRulesOnly`, that key restricts which of your own permission rules take effect.